# Troubleshooting: cancelling a Claude plan bought on a phone

**Problem: You aren't sure where to cancel your Pro, Max, or Ultra plan.**

Work out where you subscribed. Cancellation is open at any time, and the steps to follow are those of the platform you signed up on: the web or Claude Desktop, Claude for iOS, or Claude for Android. When a plan was bought through one of the two mobile apps, the subscription and payment are handled directly on that iOS or Android device.

**Problem: You can't find the cancellation option in Claude for iOS.**

The path begins in the side menu. At the bottom of it, tap the gear or your initials, then tap "Billing." Choose "Manage subscription," and the prompts lead you through cancelling.

**Problem: You can't find it in Claude for Android.**

Bring up the side menu and look at the bottom for a gear, your initials, or your photo. Tap it, then "Billing," then "Manage subscriptions." The label is plural on Android and singular on iOS. Finish by following the prompts in Google Play.

**Problem: You removed the Claude app before cancelling.**

You can still unsubscribe by following the app store's own instructions:

- For a plan bought through Claude for iOS, use the App Store resource titled "If you want to cancel a subscription from Apple."
- For a plan bought through Claude for Android, use the Play Store resource titled "Cancel, pause, or change a subscription on Google Play."